Late one evening, the volunteer who maintains a community choir's website sees a cryptic error message on the sign-up page. He is not a professional programmer and wants to know what it means right now.

For immediate debugging, Anthropic's article "Fix software bugs faster with Claude" (October 28, 2025) advised a short route. A person visits Claude.ai, Anthropic's free web interface, and pastes the error message to get instant analysis from Claude Sonnet 4.5. Simply describing the bug was also offered as a way in, with actionable insights promised in seconds.

The article called Claude Sonnet 4.5 "our most intelligent model yet," a description Anthropic gave as of that date. The route suits the volunteer because Claude.ai needs no setup: he copies the message from the page, pastes it into Claude.ai and explains what went wrong.